**Who actually makes the Song Generator plugin in the Claude marketplace, and what does the "Verified" label next to it mean?**

Song Generator is made by MegaScenes, whose developer tier on the Claude marketplace listing is Verified. Verified plugins come from developers whose identity Anthropic has verified, so in this case the label tells you that Anthropic has confirmed who MegaScenes is. The tier is defined in terms of the developer's identity. The plugin itself is a vocal arranger that works with the MegaScenes service: it mixes a person's own voice recording with their accompaniment audio and saves the result in their MegaScenes library.